**Batch or standard request: is someone waiting?**

The deciding question for a Claude API workload is whether anyone is waiting on the reply. When someone is, for instance a customer typing in a chat window, the app should make a standard request. When nobody is, and there are hundreds of requests to send, the work can go out together at 50% less per request. Labeling a dataset, running a prompt over hundreds of test examples, or producing summaries for a large document collection all match that second case, which is what a Message Batch is for.